A person who wants Claude to analyze something in front of them can go from the Android home screen to a live camera in one tap, with a new chat created at the same time. After taking the picture, they share it with Claude. This shortcut is the camera button of the Claude Android widget, which requires Android 8.0 Oreo or later. Such use is counted against their usage limit.